**Pairing human and AI strengths**

The best applications of generative AI, such as the large language model Claude, pair what people do well with what the AI does well. The person supplies judgment, creativity and oversight. The AI supplies speed and scale. In a small business, this could mean asking Claude for an explanation aimed at a new employee, then reviewing the result with the owner's knowledge of the trade before using it.